**Q: I'm worried about errors in my module that go unnoticed and never show up properly in the logs. Which part of PR Review Toolkit looks for that?**

That job belongs to Silent Failure Hunter, the error handling agent in the PR Review Toolkit plugin from the Claude plugin marketplace. It detects hidden error handling issues and inadequate logging, which matches both halves of your concern. You start silent failure detection by asking for it, with a prompt like:

```
Review the error handling in this module
```

Silent Failure Hunter is one of the plugin's six specialized agents for pull request review, and the agents activate according to the request that you make.